**`COMPOSE_FILE` and related terminal setup**

`COMPOSE_FILE` must list every Compose file, including `docker-compose.yml` and any `docker-compose.override.yml`, if your self-hosted Claude Managed Agents stack uses extra files and you're about to replace the server API key. A custom project name gets exported as `COMPOSE_PROJECT_NAME`. Clear three Anthropic variables in the same terminal too, or Compose passes their values to the server, which uses them for model calls.

```bash
unset ANTHROPIC_BASE_URL ANTHROPIC_API_KEY ANTHROPIC_AUTH_TOKEN
export COMPOSE_FILE=docker-compose.yml:docker-compose.egress.yml
```